**Since Enterprise Frontier Safeguards analyzes our traffic for misuse, I figure that traffic also goes into improving Anthropic's classifiers. True?**

No. Anthropic states that under Enterprise Frontier Safeguards (EFS), inputs and outputs are used only for automated safety monitoring, the layer that looks for patterns of misuse across many requests. They are never used for model training or for classifier training. Anthropic words the guarantee as "We never train on your data." Like the other EFS guarantees, it applies once EFS is live with your own storage bucket.